At a shipyard, the sign-in service for the welding-schedule tool is reachable only from the internal network, and the engineer isn't sure the usual way of adding the tool to claude.ai will work.

For an MCP server behind a Claude Enterprise MCP tunnel, an OAuth authorization server that is internal, or whose source-IP allowlist blocks Anthropic, falls into one of three cases. A route is a tunnel name mapped to an internal URL.

- **The authorization server has no route:** set up OAuth sign-in in place of the standard custom connector steps.
- **It has a route but no split metadata is published:** set the Tunnel OAuth configuration in place of those steps.
- **It has both:** open the MCP server's `/.well-known/oauth-protected-resource` and confirm that `authorization_servers` lists the route's hostname. Edit the document if the hostname is missing, since sign-in can fail otherwise, then use the standard steps.